**`n` and `reps` in the pass-rate noise estimate**

`n` is the number of cases in an eval of a Claude-powered app, and `reps` is how many times each case is run. For a pass-rate metric, their product sets the noise floor, the wobble in the score below which a change cannot be seen:

```
noise floor ~ 1/sqrt(n·reps)
```

Raising either quantity lowers the floor. With 25 cases and 2 reps the product is 50, which gives about ±14 points. The relationship is approximate.